**Which packages for the Claude Cookbook insurance ticket classifier? One install line, please.**

The Claude Cookbook guide "Classification with Claude" (published May 19, 2024) installs everything with this line:

```
%pip install -U anthropic voyageai pandas numpy matplotlib scikit-learn
```

That covers six Python packages: `anthropic`, `voyageai`, `pandas`, `numpy`, `matplotlib` and `scikit-learn`. The guide's package list calls the last one "sklearn", but the name in the install command is `scikit-learn`. The guide requires Python 3.11 or later. The `voyageai` package is part of the install line even though a VoyageAI API key is optional, since the guide's embeddings are pre-computed.